Which volume holds a given session's files, and how old is it? In self-hosted Claude Managed Agents on Docker Compose, the session ID forms the end of the volume name, after the project and `-ws-`, as in `<project>-ws-<session-id>`. The creation time comes from inspecting the volume. To narrow the listing to session workspaces, filter on the label `cma-server.workspace=true`:

```bash
docker volume ls --filter label=cma-server.workspace=true
docker volume inspect <name>
```